**Q: The first request in my app feels really slow with the Claude Agent SDK for TypeScript. Is there some way to get things warmed up before the user types anything?**

Call `startup()` ahead of time. Version 0.2.89 of the Claude Agent SDK for TypeScript added it to pre-warm the Claude Code CLI subprocess before `query()` runs. The release reported that this made the first query about 20x faster when the startup cost can be paid upfront. That condition matters: the cost is moved earlier, so it helps when your app has a moment to spend on it beforehand, such as while waiting for the user's first message. Version 0.2.111 then made `startup()` and `WarmQuery` part of the public TypeScript API.